**Q: When Dolly digitizes a pupil's handwritten essay with Claude, it cleans up the spelling and grammar along the way, doesn't it?**

No, the mistakes are kept. Dolly, the education platform for UK teachers, uses Claude's vision features, its ability to read images, to turn handwritten work into digital text. Dolly CTO Owen Morgan said in Anthropic's case study: "We use Claude's vision features to convert handwritten student work into digital text while preserving the original formatting, spelling errors, and grammar mistakes." The result, he said, is that teachers get accurate digital copies of physical assignments. Dolly needed this capability because handwritten work is common in most classrooms. The case study names no specific Claude version.